**Using a second API key for just one call**

*New to the Claude API, on the SDK versions for API version `2026-10-21`. My client has a key already. Can one request use another?*

Yes. These SDK versions send the key as a bearer token in the `Authorization` header, so override that header on the request with `Bearer` plus the other key.

Python:

```python
extra_headers={"Authorization": f"Bearer {other_key}"}
```

TypeScript, in the request's options:

```typescript
headers: { Authorization: `Bearer ${otherKey}` }
```

For PHP, set `Authorization` to `"Bearer {$otherKey}"` in the request's `extraHeaders`. Ruby wants `"authorization"` set to `"Bearer #{other_key}"` in `extra_headers`. Go has an option for it:

```go
client.Messages.New(ctx, params, option.WithAPIKey(otherKey))
```

Avoid `X-Api-Key` for this purpose. In Python, TypeScript, Go and PHP it sends both keys, and Ruby also needs `"authorization"`.